**I'm reviewing a config change that adds `forward_metadata` to our self-hosted Claude Managed Agents server. What does it do, and what should I flag?**

`inference.credentials.assertion.forward_metadata` (`CMA_INFERENCE__CREDENTIALS__ASSERTION__FORWARD_METADATA`) names session metadata keys. The server passes the values of those keys to the assertion callback, the HTTP endpoint that returns a signed assertion for short-lived model gateway tokens. The callback finds them under `session.metadata` in the request body. The setting has no default and applies only with `inference.credentials.supplier: oauth_exchange`.

Flag how the callback treats the data. Each value is simply what the API caller wrote on the session, so a caller could put in any department or account name. Ask whether the callback verifies every forwarded value against your own records before it acts on it.